**I'm new to Claude plugins and noticed that Codetenet has a "Verified" label. What is that label telling me?**

Verified is a developer tier shown on listings in the Claude plugin marketplace. The marketplace explains it this way: "Verified plugins come from developers whose identity Anthropic has verified." The statement is about who the developer is. On the Codetenet listing, the developer is Kasadara Technology Solutions, so the Verified tier means Anthropic has verified the identity of that developer. The label sits on the listing next to the maker's name and the plugin's categories, which for Codetenet are Engineering and Code.